The `airline` domain of tau2-bench, the maintained repository of Sierra's τ-bench agentic tool-use benchmark, is small. According to the τ-bench setup guide for Anthropic's Picking the Right Model workshop, a 20-task slice of it runs in roughly 5-10 minutes per model. The guide says this size makes it a good stand-in eval for the workshop's sweep exercise, in which one eval is run across models and inference parameters.